**If a prompt has hidden Unicode characters in it, Claude Code just strips them quietly and sends it off, right?**

The stripping part is correct, but it doesn't go out unseen. Claude Code 2.1.277 improved prompt handling so that invisible Unicode formatting characters and tag characters in a prompt are removed, and the cleaned prompt is then shown to you for review before it is sent. The order is removal first, then your review of the cleaned text, then sending. You get to look at the version without the invisible characters before anything is submitted.